**If I use the Fund Admin plugin in Claude for month-end accruals, it posts the journal entries to the ledger for me, doesn't it?**

No. The `accrual-schedule` skill in the Fund Admin plugin drafts each journal entry (JE), and that draft is meant for a controller to approve. The plugin's listing is explicit that the JE is "a draft for controller approval, not a posting."

What the skill does produce is the period-end accrual schedule. It works through the accruals one at a time and does three things for each: it computes the entry, cites the support behind it, and drafts the JE. The skill is intended for use during month-end close.